`UnsupportedProtocolVersionError` is the response that a server MUST send, under Model Context Protocol (MCP) revision `2026-07-28`, when it does not implement the protocol version a request asks for. The error lists the versions that the server does support. It applies in two situations: the requested version is unknown to the server, or the server knows the version and has chosen not to support it.